When a new bookkeeper joins a small-business accounting service, the onboarding code needs a place to keep the tool logins that an agent will use on that person's behalf. The developer had sketched a database table for this.

With Claude Managed Agents (a beta API, reached through `client.beta()` in the Java SDK), the place is a vault, which holds credentials for MCP servers and gets attached to sessions. Creating one takes a single call with a display name:

```java
import com.anthropic.models.beta.vaults.VaultCreateParams;

var vault = client.beta().vaults().create(VaultCreateParams.builder()
    .displayName("Alice")
    .build());
System.out.println(vault.id()); // "vlt_01ABC..."
```

The returned object's `id()` starts with `vlt_`, which makes it easy to tell apart from an environment ID such as `env_...` in the service's logs. That ID is the value to store, because later calls use it to add credentials to the vault and to attach the vault to a session.